Every quote that a furniture-repair shop's assistant writes appears on screen with a small debug footer, and the footer should show a header from the HTTP reply. The developer has the reply text working with the Anthropic TypeScript SDK and assumes that the header means parsing the JSON body by hand.

Chaining `.withResponse()` onto `client.messages.create()` avoids that. It resolves to an object with two fields: `data`, the parsed message, and `response`, the raw `Response` from `fetch()`. Destructuring gives each a convenient name:

```typescript
const client = new Anthropic();

const { data: message, response: raw } = await client.messages
  .create({
    max_tokens: 1024,
    messages: [{ role: "user", content: "Hello, Claude" }],
    model: "claude-opus-5-6"
  })
  .withResponse();

console.log(raw.headers.get("X-My-Header"));
console.log(message.content);
```

One request supplies both the quote and the footer. If the Claude API returns an error status, the call throws an `APIError` and neither variable is assigned.